# Review notes: adding a `steward:` block for bots

A teammate proposes the first `steward:` block in a github.com repository's `.claude/skills/steward/SKILL.md`, so that PR Steward in Claude Code works on pull requests from other services' bots. The draft lists 22 entries in `bot_authors`, among them `renovate` and `bot:claude`, and adds an extra key for team notes. The reviewer requests changes.

**Entry format.** Rewrite `renovate` as `bot:renovate`. Every bot takes that form.

**`bot:claude`.** Remove it, because the `bot_authors` list must omit this entry.

**List length.** Removing `bot:claude` leaves 21 bots, and the maximum is 20. Drop one more.

**Extra key.** Delete it. The block accepts only `bot_authors`, `max_usd_per_pr` and `allow_auto_merge`.

These are the checks to make whenever PR Steward comments `PR Steward can't read this repository's settings for bots`, along with the fix that the comment itself names. That comment may appear on another bot's pull request.

**After merging.** The bot must be listed on the default branch. For pull requests that already show `PR Steward didn't start: a bot opened this pull request`, ask an Owner of the Claude organization to confirm that **Steward** is **On** or **On (including drafts)** for the repository. Since the repository had no block before, allow up to an hour, and then comment `@claude steward` from an account with write access.

**What the team may see later.** PR Steward has a limit for a bot's pull request. On reaching it, PR Steward posts `Claude PR Steward: I've used up this repository's limit for a bot's pull request, so I've stopped.` A person can complete the work, or can comment `@claude steward`, which restarts PR Steward with the full limit.